Every few minutes, a script at an event-ticketing startup lists all stored organizer logins and compares the result with the previous run to spot removals. The developer would prefer to be told when something changes.

Claude Managed Agents (beta, header `managed-agents-2026-04-01`) offers webhooks for this. A vault is the collection of credentials for one end user, and developers can subscribe to lifecycle events for vaults and for the credentials inside them:

| Event | Trigger |
| --- | --- |
| `vault.archived` | A vault is archived |
| `vault.deleted` | A vault is deleted |
| `vault_credential.archived` | A credential is archived, directly or with its vault |
| `vault_credential.deleted` | A credential is deleted, directly or with its vault |
| `vault_credential.refresh_failed` | An `mcp_oauth` credential cannot be refreshed |

The last event covers an invalid refresh token or an irrecoverable error from the OAuth server. These five are not the complete list of webhooks the platform provides.